Mapping controls to requirements, keeping audit dates, recording evidence and comparing requirements with the current state each get their own component in Anthropic's Operations plugin. Those four components are called control inventory, audit calendar, evidence management and gap analysis, and together they form the structure that the `compliance-tracking` skill in anthropics/knowledge-work-plugins uses for compliance tracking.